**Q: If every agent gets its own folder, won't all those `agent.md` and `environment.yaml` files be indistinguishable to `ant apply`?**

They won't, because a file named for its kind alone takes the name of its directory. The Anthropic CLI's `ant apply` (`ant` 2.18.0 or later) supports this one-directory-per-agent layout for Claude Managed Agents:

```
agents/triage/agent.md
agents/triage/environment.yaml
agents/triage/vault.yaml                # contains type: vault
agents/triage/deployment-nightly.yaml
```

Here `agent.md` and `environment.yaml` take the name `triage` from the folder. Deployment files follow the pattern `deployment-<name>.yaml`. The vault file must contain `type: vault`, since a filename never makes a vault and this one sits outside `vaults/`.